`budgetTokens(N)` sets the thinking allowance for Claude models earlier than 4.6 in the Claude API Java SDK. It belongs to `ThinkingConfigEnabled.builder()`, and the built config goes into `.thinking(...)`. Two limits bound `N`: it can be no smaller than 1024, and it has to stay strictly under `maxTokens`. Claude 4.6+ models use adaptive thinking in its place.

```java
.maxTokens(16000L)
.thinking(ThinkingConfigEnabled.builder().budgetTokens(4096).build())
```